A 400 error is how Claude's OpenAI SDK compatibility layer, which lets official OpenAI SDKs call the Claude API, answers several request settings that it will not ignore. These include `n` at any value other than 1, `temperature` and `top_p` set in the same request, and `thinking` set to `{"type": "adaptive"}`. A `response_format` other than `json_schema` with `strict: true` gets the same error, and so does an `input_audio` or `file` content part inside a `user` message. Most other unsupported fields are ignored without an error.